Some agents must visit sites that nobody can enumerate before the work begins, while others only talk to a known set of hosts. Claude Managed Agents (beta) ties the choice of network mode for a cloud environment to that difference. Only the first kind of agent justifies full outbound access, which still excludes a general safety blocklist and carries risks you should review first. That mode is named `unrestricted`. Every other agent belongs in an environment whose `networking` type is `limited`.